A trade journalist writing about AI adoption wants to know what large companies themselves say about pairing abuse detection with control of their data. Anthropic published customer statements on Enterprise Frontier Safeguards (EFS), its misuse detection compatible with zero data retention. Stripe said EFS "will enable us to use frontier models with added protection against misuse." It added: "It will also let us retain conversation logs in Stripe's AWS environment, with access and review governed by Stripe's security controls." A statement from Cisco said: "That balance, keeping enterprises in control of their data without abandoning frontier-model safety, is critical to broader adoption of advanced AI in security-sensitive organizations like Cisco." Stripe was among the enterprises that evaluated EFS in private beta.